Ineligible traffic has to be out of an AWS account before that account opts in, and the rest of the sequence for offering customers zero data retention (ZDR) on Amazon Bedrock is arranged around this. You begin by requesting access in AWS. Next, an admin links the account and accepts the terms. The third stage is checking which end customers are eligible, marking them, and relocating all other traffic. The opt-in comes fourth, followed by a check of the models you use and the setting of the account's retention mode.